**How to install the computer-use-best-practices quickstart**

These steps set up "Computer and Browser Use with Claude", the computer-use-best-practices project in Anthropic's anthropics/claude-quickstarts repository. Its README strongly discourages running the agent outside a virtual machine.

1. Install Python 3.11 or later. The `python3` that ships with macOS is version 3.9 and will not work. Either `brew install python@3.13` or the installer from python.org supplies a newer interpreter.

2. Create the virtual environment with that interpreter, replacing `python3.13` with whichever 3.11+ version was installed, and install the requirements.

```bash
python3.13 -m venv .venv
source .venv/bin/activate

python -m pip install --upgrade pip
python -m pip install -r requirements.txt
```

3. Download the headless Chromium that the `browser` tool needs. This happens once and is about 150 MB.

```bash
python -m playwright install chromium
```

The uv route is faster. With uv installed, any `python` command can be prefixed with `uv run` in place of activating the venv.

```bash
uv sync
uv run playwright install chromium
```

4. Open System Settings → Privacy & Security and grant the terminal two permissions: Screen Recording, for screenshots, and Accessibility, for mouse and keyboard control. Fully quit and reopen the terminal afterwards so that macOS picks up the change. The agent's preflight also opens these panes on the first run.

5. Provide the API key, either in a `.env` file at the repo root or as an exported variable.

```bash
cp .env.example .env  # then edit .env
# or: export ANTHROPIC_API_KEY=...
```